Requests to the Messages API endpoint `/v1/messages` that use the `memory` tool carry two eligibility statuses. One is HIPAA readiness, marked Eligible. The other is zero data retention, also marked Eligible, although restrictions apply to Covered Models. That combination of endpoint and tool is the stated scope of both statuses for the memory tool, Claude's client-side feature for storing and retrieving files between sessions.